**Q: I only want a CSV of what our claude.ai projects cost, and maybe to cap what each person spends. I assume both mean scripting the Usage and Cost Analytics API?**

Neither needs those reports. For totals or a CSV file with no code, open the "spend by project or tag" page at claude.ai/admin-settings/usage/projects, which works for the periods that it offers. Its totals count tags on chats and sessions too, whereas the API's reports by project tag (a beta feature for Claude Enterprise) count only the labels set on projects themselves. Capping spend is a separate job: to give each member a spend limit, use the Spend Limits API.